A dispatcher's `ANTHROPIC_BASE_URL` must be your server's final address once self-hosted Claude Managed Agents on Kubernetes is upgraded from 0.16.0 or earlier. The dispatcher manages sandboxes, and the new one doesn't follow redirects, so a URL that answers with a redirect can make requests fail. Stop the dispatcher and its sandboxes before editing the value, because a running dispatcher can delete sessions' files when its address changes.